**I'm worried that thread errors burn tokens or leave the stored conversation half-updated. Do they?**

They do neither. Message Threads (beta) on the Claude Messages API has five thread error codes: `thread_not_found` (404), and `thread_fingerprint_mismatch`, `thread_already_continued`, `thread_continue_in_flight` and `thread_unsupported_request` (all 400). Each is raised before the model runs. The rejected request therefore uses no tokens, and the thread, which is the conversation the API keeps on the server, stays exactly as it was.

As an illustration, after a `thread_fingerprint_mismatch` you can restore the fixed fields and resend, because the failed attempt appended nothing. A replay that you send afterwards in a new create request is a separate, ordinary request with normal pricing.